**Okay, I get the theory, but has anyone shown that letting Claude reorder search results actually changes what comes out on top?**

The Claude Academy course on Claude with Google Cloud's Vertex AI includes a before-and-after test. The query was "what did the eng team do with INC-2023-Q4-011?". With hybrid search alone (vector plus BM25), the Cybersecurity section came first. After re-ranking was added, meaning the merged results were sent to Claude for reordering, the Software Engineering section appeared first, ahead of Cybersecurity. That was the correct order, because the Software Engineering section mentions both the engineering team and the incident. In that test, Claude identified that the user was asking specifically about the engineering team's involvement with the incident.